**Best-effort references and the screenshot fallback**

Element references in Claude's browser use tool (`browser_toolset_20260801`) are handles like `ref_3` that point to page elements, and they are best-effort. Highly dynamic pages might not expose stable ones. Typical cases are virtualized lists, interfaces rendered on a canvas and pages that re-render as they scroll. On such pages, Claude falls back to taking screenshots and clicking at coordinates.